**Pausing, or keeping a key down, in Claude's browser use tool**

Sometimes a browser task needs time to pass with no input at all. In `browser_toolset_20260801`, the Claude API's browser use tool, Claude requests that pause with `wait`, giving a number of seconds as `duration`. Other moments need a key or chord kept down for a stretch rather than tapped, and `hold_key` covers those through `text` plus `duration`. The allowed span is identical for the two: no less than 0 seconds and no more than 30. Since your application runs the browser and the API leaves bounds unchecked, your code verifies the number.